**I'm writing error handling around invite deletion in the Claude API. As far as I can tell `sandbox_egress_restricted` is the only way it can fail, so one branch should cover it, correct?**

No, one branch isn't enough. `sandbox_egress_restricted` is the error code listed specifically for Delete Invite (`DELETE /v1/organizations/invites/{invite_id}`); it comes with HTTP status 403 and appears as the value of `error.details.error_code` in the response body. On top of that, any method of the Claude API can return the general HTTP errors, and this endpoint is no exception. Keep your branch for `sandbox_egress_restricted`, and add a fallback for failed responses that don't carry that code.